Once a Claude Managed Agents resource has been deleted, a webhook handler has nothing to retrieve with a follow-up `GET` call. The handler should accept the notification as the last word on that resource. In the Managed Agents beta, this applies to `session.deleted` for sessions, `vault.deleted` for vaults, `vault_credential.deleted` for credentials, `agent.deleted` for agents, `deployment.deleted` for deployments and `environment.deleted` for environments.